**No SDK here, only a shell. How do I check a Claude model's limits with curl?**

Request the model's path on the Claude Models API, with the model ID at the end of the URL. Send your API key in `x-api-key` and the API version in `anthropic-version`. For Claude Opus 4.8:

```bash
curl https://api.anthropic.com/v1/models/claude-opus-4-8 \
  -H "x-api-key: $ANTHROPIC_API_KEY" \
  -H "anthropic-version: 2026-10-21"
```

The reply is JSON containing `id`, `display_name`, `max_input_tokens`, `max_tokens` and `capabilities`. For limits, read `max_input_tokens` as the context window and `max_tokens` as the maximum output tokens. The `capabilities` object covers features such as `image_input`, `structured_outputs`, `thinking` and `effort`, each with a `supported` flag.